**Decision Guide: Draft or Block the 8D in root-cause-capa**

The root-cause-capa skill in Anthropic's Claude for Manufacturing plugin drafts an 8D, a corrective action report with parts D1 to D8, from a nonconformance report (NCR). Two conditions alone decide whether the 8D is blocked, so the same NCR gives the same outcome on every run.

**Does the NCR lack a cited requirement?** This means `requirement_cited` is null with `requirement_not_locatable` true. If so, the 8D is blocked.

**Is its `approval_state` anything other than approved?** That also blocks the 8D.

Under either block, Claude is told to state which condition applied and still to deliver the ranked candidates and the evidence appendix as a draft.

**Is the evidence thin?** The 8D is produced. D1 to D5 and D7 are populated from the evidence, and D4 keeps its ranking and its uncertainty.

**Are two candidates tied?** The 8D is still produced. Candidates are ranked by evidential strength, each with a Confirm test and a Kill test on separate, unmerged lines. Equally supported candidates are both presented, because a stated tie is a real finding that names the test to settle it.

**Has someone asked to "fill it in completely"?** The 8D is produced, yet D6 and D8 remain empty structured placeholders. They need a real-world outcome and a human signature, and a pre-filled D6 would be a false record of verification.

**Did the recurrence check find an earlier CAPA (corrective and preventive action) that failed?** D7 always describes the system-level change, and in this case it addresses why the earlier fix did not hold.